**Q: Were any real companies using Claude's enterprise-managed auth when it came out?**

Anthropic named three. When it launched enterprise-managed auth on June 18, 2026, it said HubSpot, Ramp, and Webflow were among the Claude customers rolling the feature out across their teams. The wording "among" means the three were examples and not a full list. Enterprise-managed auth is the feature that lets admins provision MCP (Model Context Protocol) connectors for a whole organization through its identity provider, so that users get connector access automatically on first login.